A two-person startup wants an agent working on customer projects, but neither founder wants to operate the process that keeps the agent going. Dmitri, who handles the infrastructure, asks whether Anthropic can host it.

That is the role of Managed Agents. The Claude Agent SDK is a library for a process you operate, while Managed Agents has Anthropic host the agent, configured through the Claude API. It is a hosted agent harness, and the harness runs the agent loop. Sessions can live in one of two places: an Anthropic-managed cloud sandbox, or a self-hosted sandbox on your own infrastructure. Dmitri could take the cloud sandbox and host nothing, or choose the self-hosted one to keep sessions on the startup's machines. He can reach Managed Agents from the SDK for his language, from the `ant` CLI, or through the REST API.